**Triage exercise: ordering three causes of lost reasoning**

An internal data-analysis agent runs on Claude Opus 5.5 through the Claude API. The model has preserved thinking, so a replayed `thinking` block stays valid only if the `system` prompt, `tools` and earlier messages are unchanged. The team writes a break profile, a summary of where conversations lose reasoning.

It opens with assumptions: scope, traffic classes, platform and model, enforcement status and quality bar. Three baseline measures follow: the share of conversations with a break, the distribution of the first-break turn, and how much of the captured slice replayed thinking.

Each cause is then logged with its `pattern` value, its site in the code, whether the edit is deliberate, and the turns of reasoning that it costs. The counts below are illustrative.

| Edit | Deliberate? | Reasoning lost (turns) |
|---|---|---|
| System prompt re-rendered each request | No | 210 |
| Background compaction | Yes | 90 |
| Connector re-lists its tools | No | 25 |

Reasoning lost sets the rank, so the re-rendered prompt comes first.

The other two depend on betas. Background compaction, like keep-tail compaction, has no natural append-only form (one that leaves sent content untouched) without `compact-2026-09-04`. A re-listing connector, like a changed tool definition under an unchanged name, has none without `inline-tools-2026-09-15`; a rename-and-withdraw form exists but seldom repays the work. Availability should be checked per platform.

If the team cannot use these betas, those rows call for a decision instead of code: measure the cost, set `prefix_mismatch_behavior` explicitly to `"error"` or `"drop_block"`, log `input_transformations` or the 400s in either case, and record each cause as *measured and decided*, with its setting and cost.